**"Fast mode unavailable due to network connectivity issues"**

"Fast mode unavailable due to network connectivity issues" is a message from the Claude Code `/fast` command. It means that the availability check failed, and requests run at standard speed. That check is the request Claude Code sends to `api.anthropic.com` before offering fast mode on the Anthropic API, and a network that blocks the host is one example of a cause. New installations are affected most, because a check that succeeded earlier keeps working from its cached result.